AgentCore Runtime, AgentCore Gateway and EventBridge Scheduler are the AWS services that Claude Managed Agents on Amazon Bedrock (beta) works with:

- Amazon Bedrock AgentCore Runtime executes the agent's built-in tools in the developer's AWS account, and each session gets a container of its own.
- Amazon Bedrock AgentCore Gateway is the source of the agent's MCP tools.
- Amazon EventBridge Scheduler is able to start sessions on a schedule.